**Why an `ant` retrieve command opens a browser-like view in the terminal**

Running a list or retrieve command of the `ant` CLI directly in a terminal brings up the interactive explorer, a fold-and-search interface, while piping that same Claude API command produces indented JSON. A create or modify command starts from the `auto` format instead, which is also indented JSON. To get a specific format in any of these cases, name it with `--format`; for instance, `ant models retrieve --model-id claude-opus-5-6 --format yaml` prints the model as YAML.